The single-agent deployment model, a pattern that concentrates on one specific use case, has three example applications in Anthropic's financial services guide to building autonomous AI agents. Under the heading of when to use it, the guide lists investment research support, compliance checking and customer inquiry handling. The list appears in Chapter 05, which covers architecture patterns for financial institutions implementing Claude in Bedrock.